The cutoff of 0.50, counted in the business's own currency, separates two outcomes when a processor settlement differs from the ledger's bank deposit. Below it, the gap counts as rounding or a fee and earns a note without a flag; at 0.50 or above, it is flagged along with the delta. A deposit whose amount and date agree within 2 days counts as reconciled. These matching rules come from month-end-prep, a skill in Anthropic's small-business plugin.